**Q: Zoom OAuth grant types. Which string goes with which flow?**

The Zoom plugin's OAuth flows guide, in Anthropic's knowledge-work-plugins repository, compares four Zoom flows by grant type, the value that tells Zoom's token endpoint which kind of authorization the app is using:

| Flow | Grant type |
|---|---|
| Server-to-Server (S2S) OAuth | `account_credentials` |
| User OAuth | `authorization_code` |
| Device Flow | `device_code` |
| Chatbot | `client_credentials` |

The two names that are easy to confuse are `account_credentials`, which belongs to S2S OAuth, and `client_credentials`, which belongs to the Chatbot flow. For Device Flow, `device_code` is the short label in the comparison table. The guide's polling code sends the full value:

```javascript
grant_type: 'urn:ietf:params:oauth:grant-type:device_code'
```